Empty text in a `ThinkingBlock` (the Claude API content block that holds Claude's reasoning) is the expected result on Opus 4.7 and later, Sonnet 5 and later, Fable 5/5.1/5.2 and Mythos 5/5.1/5.2, because these models omit the thinking display unless asked. A Go developer who wants to print the thinking has to request it on the adaptive thinking config.

```go
adaptive := anthropic.ThinkingConfigAdaptiveParam{Display: anthropic.ThinkingConfigAdaptiveDisplaySummarized}
thinking := anthropic.ThinkingConfigParamUnion{OfAdaptive: &adaptive}
```

The Anthropic Go SDK constant that opts in is `anthropic.ThinkingConfigAdaptiveDisplaySummarized`, assigned to the `Display` field.